**Churn prediction with Faraday via Claude: possible?**

Yes. The Faraday connector lets Claude model customer behavior in your Faraday account, and churn is one of the listed uses. Claude trains Outcomes, which is Faraday's name for propensity models, and these cover churn, conversion, LTV and lead scoring. Two other modeling abilities sit alongside Outcomes: Claude can discover Persona Sets and build Recommenders. The connector's tools include `create_outcome`, `create_persona_set` and `create_recommender`, and you direct the work in natural language.